**Finding the sentence in my instructions that Claude got wrong**

*I have a long prompt for converting recipes to metric on the Claude API, and one input comes out wrong. I've been deleting paragraphs one at a time to find the culprit. Surely there's a quicker way?*

Send the same request again with `display` set to `"summarized"` inside `thinking`. The thinking blocks then carry a summary of Claude's reasoning, and reading it shows where the prompt was misread.

```json
"display": "summarized"
```

You need to set this explicitly on many models, since their default is `"omitted"`, which returns thinking blocks with a signature and no text. On Claude Opus 5.6 and Claude Sonnet 5.6, a block can still come back empty with `"summarized"`, even when the response ends normally.